# When a Claude Desktop migration counts as finished

An organization that moves Claude Desktop from a cloud provider such as Amazon Bedrock to Claude Enterprise can track progress through a status file. Claude Desktop 4.16336.0 and later write `history-import-status.json` for each user, in the `Claude` data folder that Claude Enterprise uses. The file holds an entry under `imports` for each Claude account that signs in to the organization.

Completion is defined at two levels. An entry is done when its `state` reads `complete` or `nothing_to_copy`. A computer is done when at least one entry for the organization exists and all of those entries are done.

Finishing does not permit cleanup. The `importThirdPartyHistoryIntoOrgUUID` policy key must stay deployed, and the data of Claude (third-party), the app on the cloud provider, must stay on disk. This holds even when `gaps`, the list of steps that couldn't migrate everything, is empty. **Settings > Privacy > Import** depends on both.

A finished state is also not permanent. An update to Claude Desktop, or a new step that Anthropic enables, can send a `complete` entry back to `in_progress`. An entry whose `reason` is `no_third_party_profile` or `no_third_party_sessions` changes if its user later creates chats or sessions with the cloud provider.

Entries remain `in_progress` for several known reasons: the user hasn't opened Claude again, tasks run only in the VM sandbox, the organization's skills settings are off, or Anthropic has paused a step. Deleting the file is not lasting either, because Claude rewrites it the next time it opens signed in to the organization.